# Worked example: reviewing code that passes data through the Anthropic SDK for PHP

Suppose a pull request to anthropics/anthropic-sdk-php adds hand-written code that handles a query string and a JSON body before the SDK passes them on. A reviewer applies the repository's REVIEW.md, which lists issues to report as "Important" in addition to functional bugs.

**The query string.** The new code reads it with `parse_str()` and rebuilds it with `http_build_query()`. Each new call is an Important finding. `parse_str()` renames keys such as `page.token`, and both functions change how arrays and values are encoded.

**The JSON body.** The code decodes a request body like this and later encodes it again:

```php
$data = json_decode($body, associative: true);
```

With `associative` true, an empty object comes back as `[]`. The finding is Important whether the re-encoded JSON is a request body or a response body the SDK passes on, and the remedy REVIEW.md gives is to decode to `stdClass` instead.

**The validity test.** The code calls `json_validate()` on the body. That function was added after PHP 8.1. The package supports PHP 8.1 while its continuous integration (CI) runs 8.3, and any call to a function added after 8.1 is Important.

**The request itself.** If the body is part of a request the caller built, a general rule also applies: code that validates, reorders, defaults or drops part of such a request is Important. The reviewer also reports any client-side copy of validation that the API does, and any code that fails on an enum member, union variant or field this SDK version does not know.